Priya is writing type definitions for the browser actions her team handles, and she has reached the one that runs a script inside a web page. She expects a long list of options, perhaps a field for arguments or a language setting, and asks a colleague how many she needs to model.

The answer is two. In the Claude Messages API, the browser `javascript_exec` action uses the `BrowserJavaScriptExecInput` object. Its `text` field is a string containing the JavaScript to execute in the page context. Its `tab_id` field is an optional string or null that picks the tab, falling back to the active tab when left out. A minimal input:

```json
{
  "text": "1 + 1"
}
```

Because the action returns the value of the last expression, `text` holds an expression and does not use `return`.